**Q: Since Claude Haiku 4.5 strips thinking, can I leave thinking out of my context math when a user follows up after a tool call?**

Only the earlier thinking. A new `user` turn outside the tool use cycle prompts Claude to generate a fresh thinking block and continue from there. That block belongs to the current `assistant` turn, and it counts toward the context window on Claude Haiku 4.5 just as it does on models that keep previous thinking, such as Claude Opus 4.5.

Stripping in the Claude API covers previous thinking blocks, like the one that came with the finished tool request. For the follow-up turn, budget for the tools, the messages, the tool use and tool result blocks, the new thinking and the text response.